Ahmed, a freelance web developer, has a small helper program running on his laptop that offers tools over the Model Context Protocol (MCP). He starts it in one terminal, opens Claude Code in another, and finds that Claude has no idea the helper exists.

The missing step is registration. Claude Code includes an MCP client, and an MCP server such as Ahmed's helper is registered with it from the command line:

```bash
claude mcp add [server-name] [command-to-start-server]
```

The first placeholder is the name for the server. The second is the command that starts it. A server called `documents` that launches with `uv run main.py`, for instance, is added with `claude mcp add documents uv run main.py`. Ahmed substitutes his own name and start command, and Claude Code then connects to the server automatically when it starts up.